A well-formed domain entry can still get a Claude API request rejected when it clashes with the organization's settings. Allowing a domain that the organization blocks brings a `400` error, and the message names the entries in conflict. Allowing a domain that is missing from the organization's allowed list brings a validation error. Both checks compare the request-level `allowed_domains` field on a web tool, such as web search or web fetch, with the organization-level domain restrictions configured in the Claude Console.